**Rolling out to many users who lack AWS tooling**

Suppose an organization wants Claude Desktop on 3P to reach Amazon Bedrock for a wide group of employees, none of whom have the AWS CLI, and it also wants each person identified in CloudTrail. Having users authenticate through IAM Identity Center within the app covers both needs, with nothing to prepare on the devices. This option is called in-app AWS sign-in, and administrators configure it with the `inferenceBedrockSso*` keys.